Medgate is a telemedicine provider that Anthropic's customer case study on Claude Code describes as one of Europe's largest. The company connects 2.5 million patients with doctors remotely in Switzerland and Germany. Patients reach doctors through mobile apps, phone consultations and integrations with healthcare systems. During peak winter periods, Medgate handles approximately 3,000 consultations each day.